**Rubric format for Claude Managed Agents outcomes: JSON schema, or what?**

Write it in Markdown. The rubric is the list of criteria that the grader scores each iteration against, and every criterion should be explicit and gradeable independently of the others. "CSV has a numeric `price` column" works, and "data looks good" does not. The required `rubric` field of the `user.define_outcome` event takes one of two forms, shown here as Python dict entries. The first passes the Markdown inline from a string, and the second points to an uploaded file by its ID.

```python
"rubric": {"type": "text", "content": RUBRIC_MD}

"rubric": {"type": "file", "file_id": rubric.id}
```